Genealogy hobbyists prize stray details, so the developer of a family history helper on `claude-opus-5-6` would rather skip the step where results are trimmed by code. The app already uses `web_search_20260318`, and the developer wants to stay on that version.

The web search tool's `allowed_callers` field decides who calls the search. On `web_search_20260209` and later it defaults to `["code_execution_20260120"]`, which enables dynamic filtering, the code-based trimming of results. Setting it to `["direct"]` turns dynamic filtering off and has Claude call web search directly:

```json
{"type": "web_search_20260318", "name": "web_search", "allowed_callers": ["direct"]}
```

The same field is relevant to data retention. Web search is eligible for Zero Data Retention (ZDR), with restrictions applying to Covered Models. Dynamic filtering is the reason that `web_search_20260209` and later versions are not eligible for Legacy ZDR, EFS ZDR or HIPAA readiness by default.